**The enrollment URL route and its permission**

*Since `/v1/user_profiles/{id}/enrollment_url` is a `POST` on an existing profile, I assumed `UpdateUserProfile` handles it on Claude Platform on AWS. Or is it `CreateUserProfile`?*

It's neither. That route has a dedicated AWS IAM action, `CreateUserProfileEnrollmentUrl`. The three `POST` routes for user profiles map like this:

```text
POST /v1/user_profiles                      CreateUserProfile
POST /v1/user_profiles/{id}                 UpdateUserProfile
POST /v1/user_profiles/{id}/enrollment_url  CreateUserProfileEnrollmentUrl
```

A principal that can create and edit profiles still needs `aws-external-anthropic:CreateUserProfileEnrollmentUrl` granted before it can call the enrollment URL route. In CloudTrail, the call is classified as a Data event (a data-plane operation), the same as the other user profile actions.